**Q: How do I undo a connector block in Anthropic's organization API?**

Use the Delete Connector Request Block endpoint, which is part of Anthropic's beta organization API. A Connector Request Block is what blocks one directory connector for an organization, and deleting it takes a `DELETE` request with the connector's `directory_connector_id` in the path:

```
DELETE /v1/organizations/connector_request_blocks/{directory_connector_id}
```

The request removes the organization's block for that one directory connector. Its purpose is to let members of the organization ask for the connector again. To check which blocks exist before deleting one, call `GET /v1/organizations/connector_request_blocks`, which lists them with the most recently set first.